# Two ways the Research Desk does its work

The Research Desk workshop in Anthropic's anthropics/cwc-workshops repository builds an SEC-filing research desk on Claude Managed Agents. The desk works either through a live chat with the head of research or through a scheduled deployment that writes a weekly memo, and the two differ in whether the orchestrator is involved. The orchestrator is a long-lived in-process watcher in the app's server.

| | Chat with the head of research | Scheduled weekly memo |
|---|---|---|
| Orchestrator | Answers the `dispatch_analysts` custom tool call | None answering custom tools |
| Method | Dispatches one analyst session per ticker | Works directly from memory and EDGAR |
| Output | A report in the conversation | A memo written to `/memos/` |

The chat path depends on the server. If the head never responds after dispatching, TODO(workshop-7), the stub that answers the tool call, must be implemented and the dev server must have stayed up. Restarting the server makes it re-check for dispatches that went unanswered.

The memo path avoids dispatching precisely because nothing would answer the call. Its run looks through the watchlist for filings newer than the desk's notes and refreshes the memory store for anything new before writing. The **Memory** tab displays the memo, and **History** there shows each note from every analyst across all runs.

For production-grade dispatch handling, the workshop suggests webhooks instead of the in-process watcher. Its other suggested next steps are outcomes with file-based rubrics for richer grading, more tools for the head or MCP servers with vault credentials for internal data, and self-hosted environments if filings analysis must run inside one's own network.